**Okay, I filled in the URLs and the claims in Entra for Claude. Am I done with SAML, or does Claude need something back from Microsoft's side?**

One exchange remains. Download the **Federation Metadata XML** file from the Claude application in Microsoft Entra ID, then upload it in the WorkOS setup flow when the flow prompts you for it. That flow lives in Claude's Identity and access settings: claude.ai/admin-settings/identity on Team and Enterprise plans, or platform.claude.com/settings/identity for Console organizations. Uploading the file is the last part of the SAML configuration step.